**Will Claude be able to read this OneDrive or SharePoint file?**

An old .xls spreadsheet, a .ppt deck, a .doc report, and a PDF are all readable by Claude straight from OneDrive or SharePoint, along with current Word, Excel, and PowerPoint files. Nine plain-text extensions work too: .csv, .tsv, .json, .xml, .html, .htm, .log, .md, and .txt. Together these make up the supported file types of the Microsoft 365 connector, which can't read other formats. Files stored in SharePoint require a work or school account.